**Q: Surely a longer, structured final answer makes a Claude agent more accurate? I'd pay a bit extra for that.**

Anthropic's test didn't bear that out. On an earlier model, a small bug-report triage agent ran under three final-answer instructions, three runs each, with the same model and tools:

- One line: $0.49 USD per run
- Two lines (the original): $0.57 USD per run
- A memo with six headed sections: $1.40 USD per run

All three scored between 78% and 85% correct, within run-to-run noise of one another. The format moved cost far more than it moved accuracy, and the memo cost well over twice the original. In your prompt, request the answer someone will actually read, not the one that looks thorough.